**Empty `thinking` blocks ahead of a tool call**

A `thinking` block in a Claude Messages API response doesn't always hold reasoning. On some Claude models, it can be where text written before a tool call ends up, instead of a `text` block. This applies to any tool call, including `wait`, the tool that Claude calls with async tools when it has nothing else to do or say until a slow call's result arrives. On those models, the default `thinking.display` setting returns the block empty, so the application receives the block without the words in it.